**Q: I ran `/new-sdk-app` and it only asked one thing, then stopped. Why not list all the questions up front?**

The command is written to work that way. `/new-sdk-app`, the Claude Agent SDK scaffolding command in the Agent SDK Development Plugin (`agent-sdk-dev`, in `anthropics/claude-plugins-official`), tells Claude to make the experience interactive and educational. It states "ASK QUESTIONS ONE AT A TIME" and forbids asking multiple questions in a single response. Claude begins with only the first requirement question and waits for your answer before moving to the next. The command's stated reason is that this makes it easier for the user to respond.

The first question is "Would you like to use TypeScript or Python?"